**`stop_reason: "refusal"` on Claude Fable 5.2**

`stop_reason: "refusal"` is how the Claude Messages API reports that safety classifiers declined a request to Claude Fable 5.2 (`claude-fable-5-2`). The response arrives with HTTP status 200, not with an error status, so the decline is visible in the JSON body. With the cURL output saved in a shell variable named `response`, `jq` reads the field:

```bash
echo "$response" | jq -r '.stop_reason'
```